**Q: How does the legal plugin's /review-contract handle the "whose law applies, and where do we argue" clauses?**

Under governing law and dispute resolution, the /review-contract skill in Anthropic's legal plugin tells Claude to review choice of law and the dispute mechanism (litigation, arbitration, or mediation first). It also covers venue and jurisdiction for litigation, arbitration rules and seat if arbitration applies, jury waiver, class action waiver, and prevailing party attorney's fees. Four common issues are listed: an unfavorable jurisdiction with an unusual or remote venue, mandatory arbitration with rules favorable to the drafter, waiver of jury trial without corresponding protections, and no escalation process before formal dispute resolution.